**Updating mod tests that match an origin exactly**

Tests for a Claude Code mod (extension code in a plugin) that check `next.origin` by exact comparison need updating for version 2.1.333, released November 30, 2026. On the mod's own `$` calls, that origin began carrying more fields, and the expected value has to include them. The fields are `pluginId` and, only in cases where it applies, `isOfficial`.